A complete cache miss right after routing an ongoing conversation to a different Claude model is expected, however carefully the prompt text was preserved. To keep reusing the cached prefix, send every request in the conversation with the same `model`. The underlying property of Claude API prompt caching is model scoping: cache entries belong to the model for which they were written.